**`display: "titles"` applied to update blocks**

`display: "titles"` is a Claude API thinking setting under which a progress update block, the beta `thinking` block that models such as Claude Sonnet 5.6 write before a tool call, holds at most one thinking title. One case differs. A response that stops early shortly after a tool call or result can end in a stand-in update for the unfinished work, and under `"titles"` that block contains `This part of the response was interrupted before it finished.` followed by a newline.